**Q: I'm new to plugins. Once Netlify Skills is installed in Claude Code, I think I can just describe what I want without switching a skill on first. Is that true?**

Yes, that is how the plugin's marketplace listing describes it. Once the Netlify Skills plugin is installed, its skills activate automatically when you are working on Netlify projects. You ask Claude to help with any Netlify feature, and according to the listing it will draw on the relevant skill, meaning the bundled reference for that part of the platform.

An ordinary request is enough. One of the listing's own examples is "Add an edge function for geolocation-based redirects". The two conditions are that the plugin is installed and that you are working on a Netlify project.